A food bank's volunteer scheduling app is nearly done, and its developer has a thirty-minute call with the director to register it so it can call Claude without a server. He wants to know what to have ready.

The registration is an app integration for App Attest, the no-back-end authentication mode of Claude for Foundation Models (a beta Swift package for the OS 27 betas). Three things are needed first:

- The admin role in the Claude Console organization. If only the director has it, she creates the integration.
- The Apple Developer Team ID.
- A workspace to bill for the app's usage. App Attest doesn't work in a workspace with Anthropic Human Review turned off.

They should settle the workspace before the call. Each app integration belongs to one workspace, and that choice can't be changed later. The integration is created at `platform.claude.com/keys/app-integrations`.